**Q: Some of my charts are poor scans. How does clinical-note-extract handle text that can't be read?**

Anthropic's clinical-note-extract skill, in the anthropics/healthcare repository, does not solve OCR (optical character recognition) or scanned-document quality. Its `failure-modes.md` file says that if the input is a low-quality scan, extraction quality is bounded by OCR quality. For passages of the note that are illegible, the file says to flag them with this null reason:

```
null_reason: "mentioned_unclear"
```

The `null_reason` field is how the skill explains an absent value. It reports such values as explicit nulls with a reason and never as guesses.